A weather-alert app runs two services on Claude Models on Google Cloud (Anthropic managed): one rewrites forecasts in plain language, and the other translates them. Each has its own workspace inside a single Google Cloud project. After the developer gives the translator permission to call Claude, it turns out that the same permission works in the forecast workspace too.

This follows from how the platform splits two jobs. Choosing a workspace happens in the request's base URL. Granting access happens through IAM (identity and access management) roles, and those roles are assigned on the Google Cloud project, one level above the workspaces. A role granted once therefore applies to every workspace that the project contains.

Pointing the translator's base URL at the translation workspace decides where its requests go. It does not narrow what the role allows.